**Can Claude look across both my work Gmail and my personal Gmail at once, or am I stuck with one?**

Claude supports connecting more than one Gmail account, and the same holds for Google Calendar and Google Drive. With several accounts connected, a single chat can search all of your inboxes, so you could look for an email without knowing which address received it. The calendar side works similarly: in one chat, Claude can find a time that works across your calendars. Multiple Google accounts are in beta, and the plans covered are Free, Pro, and Max.